A bike-rental company's dispatch agent began rejecting work after it was pointed at a different Claude Platform workspace. The developer wrapped the calls in a retry loop, but every attempt to start the Claude Managed Agents session returns a 400 error with this code:

```
workspace_human_review_disabled
```

The cause is a workspace setting, so retrying doesn't address it. The workspace has Anthropic Human Review off (Anthropic's team doesn't review automated safety findings there) and doesn't meet the conditions for running sessions in that state. Creating a session or sending one a message usually returns this error. In some workspaces the request succeeds and the session fails when it runs, so a successful create call isn't proof that the workspace can run sessions.

The developer can avoid the limit by using a workspace that has Anthropic Human Review on.